**Turn three of a Claude message thread: do I keep pointing at the first response's ID as if it were a thread ID?**

Move the pointer forward instead. In message threads, the Messages API beta (header `message-threads-2026-08-12`) that holds a conversation briefly on the server, each new response `id` is the one to use on the following turn. Turn three therefore references the response from turn two. Send only the messages added since that response, and omit `system` and `tools`, since the thread retains the values from the create request. In Python, with `client` as your Anthropic client and `second` as the turn two response:

```python
third = client.beta.messages.create(
    model="claude-opus-5-6",
    max_tokens=1024,
    messages=[{"role": "user", "content": "And what about express shipping?"}],
    thread={"type": "continue", "previous_message_id": second.id},
    betas=["message-threads-2026-08-12"],
)
```